An IT administrator at a logistics company is rolling out Claude Desktop, which the company deploys with its own model provider. During the pilot he finds that several dispatch-office machines can't run a virtual machine at all, and he expects to strike those desks from the rollout.

He doesn't have to. Cowork normally runs a task's shell commands in a virtual machine (VM) when the task runs on the user's computer, and some computers can't run one. For an organization that deploys Claude Desktop with its own model provider, Claude still runs Cowork tasks on such a computer. The difference is that those tasks have no shell commands. The administrator can keep the dispatchers in the rollout and tell them that work depending on shell commands, such as `git clone` or a package install, belongs on a machine that can run the VM.